"What exactly am I signing off on?" asks the operations engineer at a bike-share company. Colleagues send her instruction folders for the Claude assistant that mechanics use, and her only check is to try one question and see whether the reply looks sensible.

These folders are Agent Skills, and the enterprise approach is to set approval gates on five dimensions before deploying any of them:

1. **Triggering accuracy:** the Skill activates on the right queries and stays inactive on unrelated ones.
2. **Isolation behavior:** it works correctly alone.
3. **Coexistence:** adding it does not degrade other Skills.
4. **Instruction following:** Claude carries out its instructions accurately.
5. **Output quality:** the results are correct and useful.

Her single trial question touches little more than the last item. A brake-repair Skill should clear all five gates before mechanics receive it.